A Claude Managed Agents (beta) session cannot be created without an `environment_id`, so an application needs a way to make an environment or find an existing one. Making a new one takes `POST /v1/environments`. Looking up a known ID takes `GET /v1/environments/{id}`. Browsing them all happens in pages, using the `limit` and `page` parameters on `GET /v1/environments`.